A mobile developer, Wei, keeps product specs and writing rules in a workspace he set up in Claude Cowork. When he switches to Claude Code to start building, he looks for that workspace and can't find it.

His workspace is a classic project, the kind that groups related tasks with their own files, context, instructions, and memory, and that works the same way in Claude Cowork and in Claude. Classic projects aren't available in Claude Code.

The new version of projects, which is in beta, does work in Claude Code where it's turned on, so that is the version Wei needs there. He should know one restriction before relying on it with teammates: projects on the new version (beta) can't be shared.